**Which organizations can query Plugins through the Claude API**

An organization on Claude Platform (Claude Console) cannot read a Plugin's installation settings through the Claude API, and the same is true of any organization that has HIPAA readiness enabled. Access requires being a Claude Enterprise organization outside those exclusions. These conditions govern the whole Plugins API, which covers requests such as `GET /v1/organizations/plugins/{plugin_id}/installation_settings`.